Forty lines of hand-written HTTP code sit in a bakery's ordering site, left by a developer who started wiring up Claude to write the daily specials board. Her successor would prefer a ready-made TypeScript client but does not know the package name or how to load it.

The client class for the Claude API in TypeScript is `Anthropic`, published on npm in the package `@anthropic-ai/sdk`. One command adds it to the project:

```bash
npm install @anthropic-ai/sdk
```

`Anthropic` is the package's default export, so the import is written without curly braces:

```typescript
import Anthropic from "@anthropic-ai/sdk";

const client = new Anthropic();
```

Created with no arguments, the client resolves credentials from `ANTHROPIC_API_KEY`, `ANTHROPIC_AUTH_TOKEN` or an `ant auth login` profile. The specials-board request then goes out through `client.messages.create`, replacing the hand-written code.